Dmitri maintains the server for a ticketing app, and a separate team owns the mobile client in its own repository. Each side looks fine when reviewed alone, yet he suspects that each assumes the other is checking user input.

Claude Security, Anthropic's vulnerability-finding product, handles this by letting one project hold multiple repositories. With the client and the backend in the same project, Claude can catch issues that live between services. Anthropic's own example matches Dmitri's worry: a backend that trusts input a client was supposed to validate. He would add both repositories to one project and choose the branch and scope for each. This capability is part of the version announced on October 21, 2026, in public beta for Claude Enterprise customers.